Counsel for a hospital group is reading a timeline of events before a call with outside lawyers. One line says a notice was delivered on a certain day, and a bracketed tag sits beside it. She would like to repeat the date on the call and wonders whether she can trust it.

She should check it first. In the Litigation Counsel Plugin (litigation-legal), part of Anthropic's claude-for-legal repository, that tag has this form:

```
[VERIFY: specific fact]
```

It flags a factual assertion that has not yet been confirmed to source, and counsel verifies the fact before relying on it. The plugin's README treats the marker as an action item, not a disclaimer. She confirms the delivery date against the underlying record before using it, and until such markers are resolved the document is not final.